The Affinity plugin for Claude includes seven list tools. Six of them start with `get_`: `get_lists`, `get_list_info`, `get_list_fields`, `get_list_field_dropdown_options`, `get_list_entries` and `get_single_list_entry`. The seventh, `create_list_entry`, is one of the plugin's three create tools. All seven are named on the plugin's Claude marketplace listing.